Web search is switched off for a fiction-editing agent, and its sessions have a budget. A teammate then suggests storing the company's Claude key for the agent so that its scripts can request second opinions on chapters.

That would bypass both controls. An agent on Claude Managed Agents (beta) should not be given a Claude API key or a Claude API access token, even in a vault. Sandbox code can use the vaulted credential to call the Claude API directly and do anything it allows, such as starting or deleting sessions, or using web search and web fetch. The agent's tool settings, approvals, and budget do not apply to those calls.

In an environment with `limited` networking, such calls work only if `allowed_hosts` lets the sandbox reach `api.anthropic.com`. The editing team should keep the Claude credential in its own application and away from the agent.